Searching for "tide offset" returns nothing, although the developer of a sailing weather app clearly recalls working through that calculation with Claude last week. She tries three other phrases from the conversation with the same result.

The work happened in a Cowork session in the cloud, and her company uses Claude Enterprise with a customer-managed encryption key (CMEK), the organization's own key for its data. In that setup, Cowork sessions in the cloud aren't indexed. Search has only the session's title to match, so phrases from inside the session produce no hit.

She searches for words from the title, "Harbor forecast refactor," and the session appears. Chats and project files behave differently: those added or updated after the key takes effect are indexed under the organization's key.